Before go-live, an engineer at a shift-scheduling vendor drafts a checklist for serving hotel-laundry contractors through a Microsoft Foundry deployment hosted on Anthropic. Every contractor was registered earlier in the vendor's Anthropic organization, and the engineer assumes those labels work anywhere.

Each label is a user profile ID, a `uprof_` value that tells Anthropic which end customer a request is for. Foundry deployments hosted on Anthropic check it on every request.

The checklist needs one more item. Two organizations are involved: the one holding the Foundry resource and the one that created the user profiles. The first must be linked to the second. Without the link, the check can fail, returning a `400` error of type `invalid_request_error` even for a well-formed ID.

To confirm, the engineer sends one request with a real ID and one with `not-a-profile`. The real ID should succeed while the malformed one returns `400`.